Tool definitions in the Claude Agent SDK enter the context window on two schedules. Definitions for core built-in tools such as Bash, Read and Edit load in every request. MCP tools and the other built-in tools load on demand, because tool search, which finds and loads tools dynamically instead of preloading them all, defers them by default. There is an exception: in certain tool search configuration cases, every tool schema loads upfront.